"Is the bonus big?" was the entire instruction a product manager wrote for a yes-or-no check on ads, and it says nothing about offers like "up to $2000" or "huge welcome bonus."

A better model is the `judge` instruction in the Claude Cookbook guide "Content policy enforcement with Claude". A `judge` is the prose that tells Claude how to fill a derived (model-judged) field. The one for `signup_bonus_over_1000`, from the guide's synthetic ad domain, covers three answers:

- True: a sign-up, welcome, new-customer, new-account or first-deposit bonus stated above $1000, such as "$1,500 welcome bonus".
- False: no such bonus, or one worth $1000 or less.
- Null: a bonus is offered but its value cannot be determined, such as "huge welcome bonus" with no amount, or a match percentage with no cap.

It also settles edge cases. "Up to" offers use the maximum stated amount, and non-USD amounts are converted at an approximate rate.